A flashcard app plans to keep its own list of open restrictions, removing a row only when a notice says the restriction ended. A reviewer asks what happens to the row if the learner closes the account and the app deletes the matching user profile.

The row would stay forever. On Claude Platform, deleting a user profile ends its open enforcement actions (restrictions or bans) without a `user_profile.enforcement_action_resolved` event. The app should clear those rows itself in the same code that deletes the profile.

The handler also needs a branch for missing profiles. When it looks up the profile named in an event, a `404` means the profile was deleted:

```
GET /v1/user_profiles/{id}
```

This event belongs to organization webhooks, a beta feature on the Claude API. Delivery of user profile events isn't live, so Anthropic doesn't send them, and the handler is built from the documented format.